An account summary posted in the channel lists Jordan as the customer's purchasing manager. Darnell, who sells industrial software to this company, knows that Jordan leads operations. The summary came from Claude Tag, which is Claude added to the channel as @Claude and connected to the team's customer relationship management (CRM) system.

Darnell replies in the thread with the right role, and Claude Tag revises its answer, as it does when someone corrects a detail in the thread. Since the same mistake could happen again, he also asks Claude to remember the correction for the channel: "@Claude remember for this channel that Jordan is head of operations." That request uses channel memory, the Claude Tag feature for having something remembered for the channel.